A translation service sends the same style instructions and example pairs on every Claude API call, then a different sentence to translate. Caching through the end of the prompt would include that sentence, so each call would write its own cache entry and no later call would read it. Caching only through the last shared block lets the calls reuse the preamble. The boundary is set with a `cache_control` breakpoint at the point where the shared portion ends, a layout called shared prefix, varying suffix.